Hannah teaches an evening programming course and wants Claude Code to act like a tutor while she demonstrates in the terminal. She opens each class by typing a paragraph asking it to explain as it goes.

An output style is the Claude Code feature for this. It is a set of instructions that adjusts how Claude works, useful for teaching or review modes and for adapting Claude Code to uses beyond coding. Each Markdown file in `~/.claude/output-styles/` defines one style, so Hannah can save her paragraph as `~/.claude/output-styles/tutor.md`.

Timing matters. In the terminal, Claude Code reads styles at startup, so she has to restart Claude Code after adding the file and again after any edit. Then she can select the style with `/output-style` in a session.